After a spend cap stops a Claude Managed Agents session, a developer usually wants to know what was spent, what the limit was, how many tokens went in and out, and how long the session was active. One call in the Python SDK (`anthropic>=0.121.0`, beta `managed-agents-2026-04-01`) answers all of these: `client.beta.sessions.retrieve`. Its `status` reads `idle` for a `budget_reached` pause. The spend may sit slightly above the limit, as with $0.12 against $0.10 in Anthropic's cookbook example, because enforcement happens between model requests.

```python
s = client.beta.sessions.retrieve(session.id, betas=["managed-agents-2026-04-01"])
print(s.usage.list_cost.amount, s.budget.max_list_cost.amount)  # cents
print(s.usage.input_tokens, s.usage.output_tokens, s.usage.active_seconds)
```